**Security Walkthrough: Tracing Credentials Through the Anthropic Terraform Provider**

The Anthropic Terraform provider (beta) acts on Claude Platform with your Anthropic credentials. Three questions trace those credentials through a run at a terminal.

**Which code can see them?** The provider that Terraform installs can. Only one source address is official, `anthropics/anthropic`, and a provider pulled from a different address could read your credentials. Compare this block character by character:

```hcl
terraform {
  required_providers {
    anthropic = {
      source = "anthropics/anthropic"
    }
  }
}
```

**Where do they come from?** The provider requires Terraform 1.11 or later and the `ant` CLI. Running `ant auth login` stores your login in a profile, meaning a named configuration file, and the provider picks up that profile. Two environment variables outrank it in the lookup order: `ANTHROPIC_API_KEY` and `ANTHROPIC_AUTH_TOKEN`. One of them is enough to override the login, so clear whichever your shell exports:

```bash
unset ANTHROPIC_API_KEY
unset ANTHROPIC_AUTH_TOKEN
```

**Which organization may they act on?** The provider block settles this by pinning the configuration to a single organization:

```hcl
variable "organization_id" {
  type = string
}

provider "anthropic" {
  organization_id = var.organization_id
}
```

Every plan checks that the credentials belong to the pinned organization and stops if they belong to another. You can read the ID from the output of `ant auth status` or from the Organization settings page in the Claude Console. Pass it to Terraform as a variable, replacing the zeros with your own ID:

```bash
export TF_VAR_organization_id="00000000-0000-0000-0000-000000000000"
```

The pin compares organizations. To be sure that the provider uses your login and not an exported key or token, you still need the `unset` step.